Anthropic Sandbox Runtime (srt) on Linux creates temporary mount points on the host for `denyWrite` paths that do not exist yet. A process that dies without an exit event (`SIGKILL`, OOM) cannot remove them, and nothing removes them later. They cannot be told apart from the user's own empty files or directories, or from the mount points of another process's sandbox that is still running. A later command finds an existing path, binds it read-only like any other, and leaves it until the user removes it.